`ThreadPoolExecutor`, from Python's `concurrent.futures`, runs the Claude Haiku 5.5 sub-agent calls concurrently in the Claude Cookbook recipe "Using Haiku as a sub-agent" (March 13, 2024). `executor.map` applies `process_pdf` to each entry of `pdf_paths`, the downloaded earnings PDFs. `process_pdf` is a wrapper around `extract_info`, the function that sends one PDF's page images to the Claude API, and it always supplies the same `haiku_prompt`.

```python
from concurrent.futures import ThreadPoolExecutor

def process_pdf(pdf_path):
    return extract_info(pdf_path, haiku_prompt)

with ThreadPoolExecutor() as executor:
    extracted_info_list = list(executor.map(process_pdf, pdf_paths))
```